`references/currency-watch.md`, titled "Product Legal Currency Watch", is a reference file in the product-legal plugin of Anthropic's claude-for-legal GitHub repository. It lists the areas of product and consumer protection law most likely to have changed since model training, under four headings: children's online safety, platform and intermediary liability, FTC §5 and dark patterns, and AI transparency and synthetic content. The file carries a last-verified date of 2026-05-10 and describes itself as current as of May 2026.